At $4 USD per million input tokens, 20,000 tokens come to $0.08; at $5 per million, the same count comes to $0.10; and 1,000 output tokens at $25 per million come to $0.025. The $4 input rate belongs to Claude Opus 5.5, the model that declines, while the $5 input and $25 output rates belong to Claude Opus 4.8, the model that answers. These are the prices used in Anthropic's refusals and fallback pricing example for Claude Platform.